**EFS controls on Bedrock don't match Anthropic's guide**

*I've used Anthropic's Enterprise Frontier Safeguards guide as my reference, and I assumed everything in it about controls and retention applies identically on Amazon Bedrock. Now I'm seeing differences. Did I misconfigure something, and who do I ask?*

A difference isn't necessarily a mistake on your side. Enterprise Frontier Safeguards (EFS) on Amazon Bedrock is in beta, and for as long as the beta runs, certain controls and the data retention on Bedrock can depart from what Anthropic's EFS guide describes. Take your questions to AWS, which can supply the details. For configuration steps, including storage, keys, and Safety Cases, work from AWS's setup guide.